A second Google Cloud project is the route for a customer whose Anthropic organization already operates under zero data retention (ZDR) and who wants to enable HIPAA readiness on Claude Models on Google Cloud (Anthropic managed). In that other project, the customer sets up a separate organization. Creating it isn't enough by itself, because the new organization must also have active negotiated pricing with Anthropic before HIPAA readiness can be turned on in the Claude Console.